Two things can shift under an application during a model upgrade. First, the level applied when none is sent may fall by one: this happens going from Claude Opus 5 or an earlier Opus model to Claude Opus 5.5, and from earlier effort-capable Sonnet models to Claude Sonnet 5.6. Second, a copied level may no longer fit, as with Claude Sonnet 5.6, whose calibration differs from that of Claude Sonnet 5.5. Claude Opus 5 and Claude Opus 5.5 likewise need new tests on your own evals or tasks. The setting to retest is the effort parameter.